**Bridging a break in a customer's link**

A customer's connection ended last week, and they want to keep using your product while they arrange a new approval. You can cover those requests yourself with `bill_to: "self"`. When they're ready, reuse the profile that you created for them originally, so that their usage history isn't split. That profile is still available because unlinking never deletes it, and the Claude Console shows it with the status **Unlinked**. This is how user profiles behave in Linked billing, under the Claude Platform OAuth beta.